**Q: When I ask Claude Cowork to group customer feedback, shouldn't I leave the number of themes open so nothing gets lost?**

A number range serves you better. Telling Claude to cluster everything into "5 to 7 themes" forces real clustering, where related comments get merged, instead of leaving you with a forty-row tag list. Two benefits follow. The Voice of Customer brief, your summary for roadmap review, fits on one page. And the roadmap conversation stays on the top signals. Put the range directly in the prompt, as in "Cluster everything into 5 to 7 themes."